**Does a personal Claude API key outlive its owner's membership in the org?**

It does not. A personal key stops working when its user is removed from the organization, so any script or integration that authenticates with it fails from then on. That includes Claude Admin API scripts, which can use a personal key scoped to the organization and get the permissions of the linked account.

For work that has to continue after someone leaves, other key types behave differently. A service account key keeps working after its creator is removed and stops if its service account is archived. Workspace API keys also keep working, except in the Claude Code workspace, where each key is bound to its creator.